# Troubleshooting: member data from the Claude Compliance API looks wrong

These entries cover `GET /v1/compliance/organizations/{org_uuid}/users`, the List organization users endpoint of the Claude Compliance API.

**Symptom: the `created_at` values in `data` are not in ascending order.**
The list is not sorted by that field. Members appear in ascending order of the date on which they joined the organization. The `created_at` field records a different event, the creation of the user's account, in date-time format such as `2025-03-12T18:22:41.123456Z`. A script that needs members ordered by account creation has to sort on `created_at` itself after fetching them.

**Symptom: a report's "joined on" column was filled from `created_at`.**
Relabel the column as account creation. The join date determines the position of a member in the array, but none of the five member fields (`id`, `created_at`, `email`, `full_name`, `organization_role`) holds it.

**Symptom: a custom role assigned to a user does not appear in `organization_role`.**
That field reports the user's built-in role within the organization. A built-in role is distinct from any custom RBAC (role-based access control) roles that may also be assigned to the same person, so a custom role name is not a value to expect there.

**Symptom: someone who used to be in the organization is absent from the results.**
The endpoint lists current user members of the organization, so the results describe present membership.